Three different 403 errors show up in Rafael's integration tests, all to hosts that are on his allowed list. He runs srt-proxy, the standalone proxy of Anthropic's Sandbox Runtime, where a separate process called the decider approves each request. The `X-Deny-Reason` header explains each one. `opaque_tunnel` is a CONNECT that would not be TLS-terminated, since proxy-only mode refuses tunnels it cannot read into. `plaintext_header_set` means the decider allowed a plain-HTTP request with header sets while `--plaintext-header-set` is off; the flag is off by default so that a credential never travels in cleartext. The decider can allow such a request without sets, or the proxy can start with that flag. `bodyless_method_body` means the decider asked for the body of a `GET`, `HEAD` or `OPTIONS` request that has one.